**How the three clouds differ at the end of linking**

Anthropic's Verification Portal can link an AWS account, a Google Cloud project, or a Microsoft Azure subscription to an Anthropic organization. Several of the later rules name only some of these clouds, and a team that works in more than one should know which is which.

*All three clouds.* A cloud admin grants Anthropic verification access during setup. Each linked account then has a page in the portal, and its **How to revoke** section tells you how to take that access away. Doing so doesn't end the link.

*AWS accounts and Google Cloud projects.* Three rules are stated for this pair:

- **The use question.** Once access is granted, the portal can ask whether the account is for **Internal use** or **Customer use** before you verify. Correcting that choice later takes Anthropic support.
- **Refreshing.** With verification access removed, you can't refresh the linked account. Grant the access again first, then refresh.
- **The Cyber Verification Program.** A finished link leaves a task open, which is turning on program access for the linked account.

*Google Cloud projects only.* The identifier changes between entry and display. The link form takes the project ID, not the project number, while the portal's list shows the project number. If you keep an inventory of linked accounts, recording both values lets you match the portal's entry to the project.

For comparison, an AWS account is entered by its 12-digit account ID, and an Azure subscription by its subscription ID and directory (tenant) ID.